**Q: I'm inspecting the message stream from my Python Claude Agent SDK agent. When it hands work to a subagent, what does that tool call actually contain?**

You'll see a call to the Agent tool, which was named `Task` before claude-agent-sdk 0.2. The main agent supplies parameters such as `description`, `prompt` and `subagent_type`. In the Claude Cookbook's chief of staff example, a delegation about hiring looks like this:

```json
{
  "description": "Analyze hiring impact",
  "prompt": "Analyze the financial impact of hiring 5 engineers...",
  "subagent_type": "financial-analyst"
}
```

In that call, `description` is a short label for the job, `prompt` carries the request being delegated, and `subagent_type` names the `financial-analyst` subagent, which the example defines in `.claude/agents/financial-analyst.md`. The Agent tool then executes that subagent in a separate context and returns its results to the main agent.